**I expected an MCP server and its credentials to be configured together. Why does my Claude Managed Agents setup seem to split them across two requests?**

They belong to different objects. The server is declared on the agent, in the CreateAgent `mcp_servers` array, which allows at most 20 entries with unique names:

```json
"mcp_servers": [
  { "type": "url", "name": "github", "url": "https://api.githubcopilot.com/mcp/" }
]
```

Credentials come from a vault, which holds MCP auth and environment variables. You attach vaults to the session through the optional `vault_ids` array of CreateSession:

```json
"vault_ids": ["vlt_abc123"]
```

One exception applies to the server list: passing `agent` as `{type: "agent_with_overrides", ...}` lets a session override `mcp_servers` locally. Agent, session and vault calls all use the beta header `managed-agents-2026-04-01`.